A podcast producer records interviews over Zoom with a Windows bot that a friend wrote. The bot saves sound as `audio.pcm`, and the producer wants to listen to it first and then get a WAV file for editing.

PCM audio captured raw through the Zoom Meeting SDK for Windows has no header, so its format has to be spelled out. The zoom-meeting-sdk-windows skill from the partner-built Zoom plugin gives one command for each job. To listen:

```cmd
ffplay -f s16le -ar 32000 -ac 1 audio.pcm
```

To convert to WAV:

```cmd
ffmpeg -f s16le -ar 32000 -ac 1 -i audio.pcm output.wav
```

Both commands describe the audio the same way: signed 16-bit little-endian PCM, a 32000 sample rate because Zoom uses 32kHz, and one channel (mono).